Automatic prompt caching for Claude is available on all platforms but one, Amazon Bedrock (`bedrock-runtime`). On that platform, a request containing a top-level `cache_control` field, which is how automatic caching is enabled, receives a 400 error. The alternative there is explicit cache breakpoints, which place `cache_control` directly on individual content blocks.